"Why did it stop?" is the question a beekeeping-supply shop's developer cannot answer. The shop's order assistant runs on Claude Managed Agents, a notice says the session went quiet, and the fetched session record has no field giving a reason.

That notice is the `session.status_idled` webhook, and it covers several situations. The agent may want a tool approval, a custom tool result or the next message, or the session may have paused at its budget. The payload is thin, holding only the event type and resource IDs, and the session object has no `stop_reason` field.

To recognize a budget pause, list the session's events, find the most recent `session.status_idle` event and read its `stop_reason`. A value of `budget_reached` identifies the budget case. The two names differ because webhook types (`session.status_idled`) and stream event types (`session.status_idle`) are separate namespaces.